**Why older resources seem to vanish after enabling single sign-on**

After single sign-on is enabled on a self-hosted Claude Managed Agents server, a signed-in person may find that agents or sessions made earlier with the shared server API key don't appear in lists, and that fetching one by ID looks just like asking for an unknown ID. A colleague's agents, skills, sessions, vaults, and memory stores behave likewise, with no way to share them to a person or group. This is expected for callers holding `developer` or `user`.